Most of Noor's bug-fixing containers finish quietly, but the hardest tickets end in a stack trace just after a final message is printed.

Those runs are hitting the Claude Agent SDK turn limit, set with `max_turns` in Python or `maxTurns` in TypeScript. When a task completes within the limit, `query()` yields a result message whose `subtype` is `success`. When it reaches the limit, the `subtype` is `error_max_turns`, and `query()` raises an error after yielding that message.

For a clean exit, Noor wraps her Python loop in a try block:

```python
import asyncio
import os

from claude_agent_sdk import ClaudeAgentOptions, query


async def main():
    try:
        async for message in query(
            prompt=os.environ["TASK_PROMPT"],
            options=ClaudeAgentOptions(max_turns=20),
        ):
            print(message)
    except Exception as error:
        print(error)


asyncio.run(main())
```

The result message still prints first, so her logs show the subtype before the error is caught.